**Q: I thought skills in Claude were only for formatting rules. How big can they get, and when is it time to make one?**

Formatting rules are the simple end. A skill, which packages an approach for Claude to apply automatically, can range from those simple rules up to a complete workflow that pulls data from multiple sources, analyzes it and generates reports.

The time to create one is when you've figured out how you want a task done and want Claude to follow that approach consistently. While the work is still exploratory, or if it's a one-off task, regular prompting serves you well. Skills require Code execution and file creation to be turned on.